**Which outcomes can a batched request have?**

*I'm writing handling logic for Claude Message Batch results in PHP and planned on two branches, success and error. Is that everything?*

There are four. In the Claude API PHP SDK, each entry from `resultsStream()` reports its outcome in `$entry->result->type`, and the value is `'succeeded'`, `'errored'`, `'canceled'` or `'expired'`. Two branches would leave out the last two.

```php
foreach ($client->messages->batches->resultsStream($batch->id) as $entry) {
    echo match ($entry->result->type) {
        'succeeded' => 'ok',
        'errored'   => 'failed',
        'canceled'  => 'canceled',
        'expired'   => 'expired',
    }, "\n";
}
```

Note that `'canceled'` has a single l. The type belongs to the individual entry, so check it on each pass through the loop.